While reviewing a junior colleague's pull request for a Zoom event integration, Amara, a team lead at an events agency, notices that the access token appears in the template of fixed settings alongside the app's credentials. She wants to know whether it belongs there. The websockets skill in the partner-built Zoom plugin for Claude, found in anthropics/knowledge-work-plugins, keeps it apart. It classes `ZOOM_ACCESS_TOKEN` as a runtime-only value for Zoom WebSockets integrations and lists it under its own heading, separate from the standard `.env` keys.

Those standard keys are `ZOOM_CLIENT_ID`, `ZOOM_CLIENT_SECRET`, `ZOOM_ACCOUNT_ID` and `ZOOM_SUBSCRIPTION_ID`; the access token is not one of them. To match the skill's grouping, Amara asks her colleague to take `ZOOM_ACCESS_TOKEN` out of the `.env` template and treat it as a value that the app handles at runtime.